**Decision guide: choosing a context management feature on the Claude API**

A conversation with Claude keeps accumulating tokens until it nears the context window, the limit on text the model can reference at once. The right response depends on what is filling that space.

**Conversations regularly get close to the limit.** Choose server-side compaction. It condenses the earlier portion of the conversation into a summary automatically, on the server, which lets the exchange carry on beyond the context window limit. Check the model first: compaction is a beta feature, offered for Claude 4.6 and later models and for Claude Mythos Preview.

**Old tool output is piling up in an agentic workflow.** Context editing covers more specialized needs than compaction does. Its tool result clearing strategy removes old tool results.

**Thinking from earlier turns needs managing.** Context editing has a second strategy, thinking block clearing, which handles the thinking blocks left by previous turns.

**A long, repeated prefix is already cached.** Prompt caching is not a way to gain room. A cached prefix takes up its place in the context window like any other input. Caching alters the price of those tokens and leaves the count against the limit as it was.

**The agent's work spans several sessions.** Put the effort into the state artifacts the agent leaves behind, and shape them so a fresh session regains its context fast. The memory tool's multisession pattern shows one worked-out approach.

For long-running conversations and agentic workflows in general, compaction is the primary strategy, and context editing supplies the additional, narrower options.